**Q: I've bolded a line in `CLAUDE.md`, then capitalized it, then added "IMPORTANT," and Claude Code still misses it now and then. What next?**

Move it into a hook. When you keep adding emphasis to a `CLAUDE.md` line and Claude still misses it, that's the sign the line belongs there. `CLAUDE.md` is read by the model, which decides what to do with it, whereas a hook is something you configure and Claude Code applies itself.

Check the reverse while you're there. If you have hooks for things that are only preferences, delete them and let Claude decide, since almost every guideline has exceptions that Claude can judge with the code in front of it.